After a planning week, a restaurant manager needs to find a supplier's name. She never typed it anywhere. It might be on a receipt she photographed, on the kitchen whiteboard she snapped, or in the staff meeting she recorded, all of which she saved to Evernote.

Search through the Evernote MCP server, the connector between an Evernote account and AI tools that is listed in the Claude marketplace, covers this material. According to the listing, it reaches text inside scanned documents, photos and images, and inside transcribed audio and video. As a result, handwritten pages, whiteboard shots, receipts and recorded meetings are all searchable alongside written notes. The listing calls this feature "Find what you never typed." A search for the supplier can turn up the receipt photo or the whiteboard shot, and it can reach the meeting once that recording is transcribed.